**Design note: handling the end of a workflow run in a Managed Agents client**

**Scope.** Our service drives Claude Managed Agents (beta) sessions through the Python SDK. The agent starts dynamic workflow runs, calls custom tools that we execute, and works under a session budget with an outcome defined through `user.define_outcome`.

**Decision 1: `workflow_run.status_ended` is not our finish line.** After that event the agent takes a turn on the run's ending notice, a message the server sends it. We can't observe the notice, since it is not an event, but we do see the turn's events. We therefore keep reading the stream. The exception is a run ended by archiving or terminating the session, which gets neither notice nor turn; we handle the `session.status_terminated` that follows.

**Decision 2: we expect no outcome evaluation during a run.** None starts while a run is running. The agent's turn on the ending notice can start one.

**Decision 3: a budget pause blocks the closing turn.** If a run ends while the session is paused at its budget, the agent gets its turn only after we raise or remove the budget. We route `budget_reached` idles to an operator for that choice.

**Decision 4: refused tool answers are not fatal.** We answer each `agent.custom_tool_use` whose `evaluated_permission` is `allow` as it arrives. The server can reject an answer with a 400 when it comes after the call's thread was archived, and we log that and carry on:

```python
try:
    client.beta.sessions.events.send(
        session.id,
        events=[{
            "type": "user.custom_tool_result",
            "custom_tool_use_id": event.id,
            "content": [{"type": "text", "text": result}],
        }],
    )
except anthropic.BadRequestError as error:
    print(f"Answer to {event.name} refused: {error.message}")
```

Here `event` is the tool call and `result` is our tool's text output.